**Deleting an "empty" system message has side effects**

A `system` entry with `"content": []` can look safe to drop once its effort level has taken hold. On Claude models with preserved thinking it isn't: taking the entry out invalidates the thinking blocks that follow it. Shifting it elsewhere, or slotting one in at an earlier point than the content already sent, has the same result. The entry is a per-message effort message (Claude API beta, select models), and the setting that determines how the API handles those blocks is `prefix_mismatch_behavior`.